# Worked example: exempting one ticket tool from the Auto mode classifier

An administrator of Claude Desktop on 3P has a `managedMcpServers` entry whose `name` is `Ticket Tracker`. Its `create_ticket` tool has a `toolPolicy` of `"allow"`. In Auto mode in the Claude tab, the safety classifier still reviews calls to that tool and can block them. The administrator has vetted the tool and wants it to run without the review.

**Building the rule.** The pattern is `mcp__<server>__<tool>`. In both names, any character other than an ASCII letter, a digit, `_`, or `-` becomes `_`. The space in `Ticket Tracker` is replaced, giving `Ticket_Tracker`, and `create_ticket` needs no change.

**Placing it.** The rule goes under `permissions.allow` in the Claude Code managed settings, next to an `autoMode` block if the file has one:

```json
{
  "parentSettingsBehavior": "merge",
  "permissions": {
    "allow": ["mcp__Ticket_Tracker__create_ticket"]
  }
}
```

**What changes.** Claude now runs `create_ticket` with no classifier review, regardless of the arguments. The same would be true if the server marked the tool as destructive, so the administrator lists only tools fit to run unattended and keeps destructive ones off the list.

**What stays the same.** The server's other tools aren't covered by this rule. A `permissions.deny` or `permissions.ask` rule for `create_ticket` would still apply. Should the tool's `toolPolicy` be `"ask"`, the `"merge"` value of `parentSettingsBehavior` keeps that policy asking.

**One side effect.** Matching is by name. If a user's own MCP server has the same server name and offers a tool called `create_ticket`, the rule covers that tool as well.